**Accounts, connection test and raw data download URL**

Three tools are named for listing accounts, testing the connection and getting a raw data download URL: `list-accounts`, `test-connection` and `get-raw-data-download-url`, in that order. They sit beside a larger set of query, alert, rule, dashboard and integration tools. The product that includes them is the JupiterOne connector for Claude, listed in the Claude marketplace with 24 tools in total.